A network administrator at a university research lab notices that developers' terminals keep contacting `api.anthropic.com`, although the lab sends all model traffic to its own cloud provider. She asks what those calls carry and whether anyone keeps track of them.

One source of that traffic is settings downloads. The lab manages Claude Code in the terminal from the Enterprise Admin Console, and at each download Claude Code sends its sign-in token to `api.anthropic.com` and receives the settings for that developer. The token is the one issued when the developer approved the sign-in in a browser; it can read their profile and configuration but can't run a model.

While usage analytics is on, Anthropic records these downloads. Each record includes the developer's Claude account ID, the time, and the Claude Code version.